Two reports reach Amara, a site reliability engineer at a video-streaming service, on a Friday evening. Playback is stuttering for many viewers, and a button on the settings page is misaligned. She must decide which one needs people now.

The incident-response skill in Anthropic's Engineering plugin classifies severity in four levels, each with a response time:

| Level | Criteria | Response Time |
|---|---|---|
| SEV1 | Service down, all users affected | Immediate, all-hands |
| SEV2 | Major feature degraded, many users affected | Within 15 min |
| SEV3 | Minor feature issue, some users affected | Within 1 hour |
| SEV4 | Cosmetic or low-impact issue | Next business day |

Playback is a major feature that is degraded for many users, which matches SEV2 and a response within 15 minutes. The misaligned button is cosmetic, so it is SEV4 and waits until the next business day.